**`mcp-proxy` keeps logging `IP validation failed`. It's just a nuisance check, right? I was going to allow `0.0.0.0/0` and move on.**

Don't. In the Claude Enterprise MCP tunnel stack, IP validation is what protects `mcp-proxy` against server-side request forgery. Allowing `0.0.0.0/0` removes that protection, and so does `disable_ip_validation`.

Leave validation on and look at the address of the MCP server that failed. Allow it only if it's legitimate. One valid case is an address in a Kubernetes Service range that falls outside RFC 1918, the private address space. If the address checks out, allow it in `upstream.allowed_ips`, the list of IPv4 addresses or ranges that the proxy can connect to.